A Zoom Chatbot API integration that sees the same event twice is meeting a known possibility: a webhook may be delivered more than one time. The fix is idempotency, meaning that handling a repeated delivery has no further effect. One way to get it is to keep a record of processed event IDs, where IDs are available. This advice appears under "Duplicate Events" in the Team Chat troubleshooting guide of the partner-built Zoom plugin for Claude, in the anthropics/knowledge-work-plugins GitHub repository.